**Being asked to log in again the next morning**

Tomás, a financial analyst, logged in to Claude Desktop yesterday. Today the app shows a **Sign in again** prompt, and he is about to file a ticket.

His company runs Claude Desktop on 3P (third-party) with Amazon Bedrock and uses in-app AWS sign-in, where the app stores an IAM Identity Center token after the user signs in. When that stored token expires or is revoked, the app shows **Sign in again**. Clicking the prompt reopens the AWS access portal in the browser, and no terminal is needed.

Re-authentication comes when the Identity Center access portal session expires. That session defaults to 8 hours and is configurable up to 90 days. An administrator can also force an earlier sign-in by deleting the user's active session in the IAM Identity Center console.